**My Entra token function keeps running long after startup. Bug?**

*On AKS I gave the Anthropic Python SDK a function through `identity_token_provider`. I expected a single call when the client is built, yet my logs show it firing again and again.*

That is the intended behavior. `identity_token_provider` is how your pod hands the SDK a token issued by Microsoft Entra ID. From there the SDK owns the second hop, exchanging the Entra token at `POST /v1/oauth/token` for an Anthropic access token, and it also runs the refresh loop. Wherever the option takes a token provider, as it does in Python, the SDK invokes the provider once more for every refresh.

Your code has one job: return an Entra access token each time it is asked. You write neither the Anthropic exchange nor the refresh logic.